**Q: Checking something: at the asset-comps research checkpoint, I can tell it to carry on even though some competitors are still incomplete, yes? And what if nobody is there to answer?**

Yes, the user's answer decides, even if gaps remain. In the asset-comps skill from Anthropic's anthropics/life-sciences repository, once the user continues past the Research checkpoint, `waypoints/progress.json` is updated to `current_phase="synthesis"` with any gaps recorded.

An unattended run follows the coverage targets instead. It stays in `"research"` only while coverage of threat Level 1 competitors is under 100% or Level 2 is under 90%, and the budget allows. On any run, once the budget is reached, the skill tells Claude to show the summary and move to `"synthesis"` without waiting, with the gaps recorded.